**Worked example: three requests with Claude API prompt caching (Python)**

A coding assistant sends the Claude API a set of tools and a long system prompt. It uses prompt caching with two cache breakpoints, which are spots marked with `cache_control`. One sits on the last tool. The other sits on the system prompt, which is converted from a plain string into a text block:

```python
if system:
    params["system"] = [
        {
            "type": "text",
            "text": system,
            "cache_control": {"type": "ephemeral"}
        }
    ]
```

A single request may hold multiple breakpoints, and they follow a fixed order: tools (if provided), then the system prompt (if provided), then messages. Assume the three requests below arrive within the default 5-minute cache lifetime.

**Request 1.** Nothing is cached yet, so this request writes the content to the cache.

**Request 2.** The tools and system prompt are identical to those of the first request. They are read from the cache and are not processed again.

**Request 3.** The developer rewrites the system prompt and keeps the tools. The response shows a partial cache read for the tools and a cache write for the new prompt. The developer pays for processing only the part that changed.

The third result has a condition: the tools alone must reach the minimum cacheable length. A breakpoint writes nothing when the content up to it falls under that minimum. Had this assistant's tool definitions been too short, the tools breakpoint would have stored nothing in Request 1, and Request 3 would have shown no partial read.